The people-report skill belongs to the human-resources plugin in Anthropic's knowledge-work-plugins repository on GitHub, where it lives at `human-resources/skills/people-report/SKILL.md`. It generates people analytics reports from a user's HR data in four varieties: headcount, attrition, diversity and org health. Its stated job is to analyze workforce data "to surface trends, risks, and opportunities."